**Q: When I list user profiles through Anthropic's beta User Profiles API, I assume the most recent ones come first. Is that right? And can I look up just one?**

That is right: List User Profiles returns the profiles in your organization newest first by default. A user profile is the record of an end customer that your platform has registered. To check the details stored for a single profile, use Get User Profile with the profile's ID instead.

```
GET /v1/user_profiles
GET /v1/user_profiles/{user_profile_id}
```

The first path lists the profiles that belong to the caller's organization. The second fetches one profile by ID. Both are documented in the beta API reference on platform.claude.com.